`platform.claude.com/spending/billing` is the address of the Billing page in the Claude Console, and buying credits there is one way to get started with the Claude API. Each purchase must be at least $5 USD. This route matters because new Claude API accounts include no free credits and the API has neither a free tier nor a self-serve trial.